**Glossary of Claude API capacity and server error terms**

**RPM.** Requests per minute, a Claude API rate limit that counts calls.

**ITPM and OTPM.** Input tokens per minute and output tokens per minute. Together with RPM, these make up the per-minute limits. Exceeding any single one is enough to get HTTP 429 (`rate_limit_error`), even when the other two have room.

**`retry-after`.** A response header to read on a 429. Its value is the number of seconds to wait before trying again. A 429 caused by the usage tier's monthly spend cap does not carry it.

**`anthropic-ratelimit-*-limit` and `anthropic-ratelimit-*-remaining`.** Two families of response headers. The first reports your limits, and the second reports how much quota is left.

**`api_error`.** The error type of HTTP 500. The fault lies with Anthropic: either a temporary service issue or a bug in API processing. The request can be retried with exponential backoff.

**`overloaded_error`.** The error type of HTTP 529, returned when API demand is high or the service has reached capacity. The condition is temporary, so the request is retryable.

**`schema_compilation_rate_limit_exceeded`.** An error code that applies to Claude Opus 5.6 and Claude Sonnet 5.6. It says that the organization has spent its share of the time available for compiling JSON output schemas. Retry later, or cut down the number of different schemas sent.

**Exponential backoff.** A retry pattern in which the wait grows after each failed attempt. The Anthropic SDKs apply it automatically to 429 and 5xx responses.